**`allowNestedUserNamespaces` in the TypeScript Agent SDK**

`allowNestedUserNamespaces` is a boolean field of `SandboxSettings`, the type of the `sandbox` option of `query()` in the TypeScript Agent SDK. When `true`, it lets sandboxed commands on Linux and WSL2 create user namespaces. Doing so loosens Bash sandboxing, so review which tools need it and what it relaxes before you turn it on. The default is `false`, and the field requires Claude Code v2.1.305 or later.

```typescript
options: {
  sandbox: { enabled: true, allowNestedUserNamespaces: true }
}
```